Another program on a game developer's laptop made her prefer a different port, so she changed the number in her setup command. Now the Asana sign-in fails with `invalid_redirect_uri`.

With the Asana plugin for Claude Code, this error is fixed by making two values agree. In the standard setup, the redirect URL in the Asana OAuth app must be exactly `http://localhost:8080/callback`, and the `--callback-port` passed to `claude mcp add` must be `8080`. The URL is Claude Code's local OAuth callback, where a listener on her machine catches the authorization code.

She has two ways forward. She can return to `--callback-port 8080` with the standard URL. Or she can keep her chosen port and register a matching redirect URL in her Asana app:

```
http://localhost:<PORT>/callback
```

Here `<PORT>` is the same number she gives to `--callback-port`.